**One more place to block Code Mode: helper output**

Blocking Claude Code's experimental Code Mode for an organization can take more than an edit to the MDM policy or managed settings file. Check whether that policy or file sets a policy helper. When it does, every `managedSettings` object that the helper already produces should carry the same setting in its `env` block:

```json
{
  "env": {
    "CLAUDE_CODE_EXPERIMENTAL_CODE_MODE": "0"
  }
}
```

This is in addition to the policy's own entry for `CLAUDE_CODE_EXPERIMENTAL_CODE_MODE`, the variable that governs whether Claude makes tool calls from JavaScript.